A teacher receiving new lesson materials from Claude should get a plain-language account of what was made and where to find it, links included. The message also notes that printing is possible once the pages are exported to PDF, and it invites requests for changes. Tools and formats stay out of the conversation. This handover guidance is in `claude-artifact.md`, the rendering guide of the `k12-lesson-plan-creation` skill in the anthropics/k12-teacher-skills repository.